**Q: Which TRES plugin skills deal with transactions and reconciliation?**

The known-skills table in `tres-request-skill-update`, the feedback skill of the TRES Finance plugin for Claude Code, includes these:

- `tres-asc845-swap-reprice-skill`: ASC 845 swap repricing to zero clearing account residuals
- `tres-explorer-tx-to-ledger`: add an explorer transaction to the TRES ledger
- `tres-tx-story`: transaction flow diagram and explanation
- `tres-recon-gaps`: reconciliation gap resolution
- `tres-asset-balance-validation`: balance validation against DeBank
- `tres-invoice-bill-matching`: match transactions to ERP invoices and bills
- `tres-cost-basis`: cost basis calculation, strategy, issues, reevaluations and exports
- `tres-rollup-rules`: sub-transaction rollup rules, which aggregate transactions